To avoid creating a certificate authority (CA) or issuing a server certificate for a Claude Enterprise MCP tunnel, let the deployed stack's setup component do those jobs. It can create and add the CA, then issue and renew the server certificate, with the CA key located in the deployment. Of the three certificate options, the one that behaves this way is the setup token.